**Decision guide: which component fits which need when building a financial agent with Claude on AWS**

Anthropic's financial services guide to building autonomous AI agents describes several components that support agent development. The need at hand indicates which one applies.

**If the agent must reach tools and data outside itself,** the relevant technology is Model Context Protocol (MCP). Anthropic developed MCP as an open framework, and it enables financial agents to connect and interact with external tools, applications and data sources.

**If the team is slowed by boilerplate code,** consider Strands Agents. It is an open source SDK (software development kit) that accelerates the building of Claude-powered autonomous agents by eliminating boilerplate so that the team can focus on business logic.

**If the team needs prompts for standard financial analyses,** look at the Financial Prompt Library, part of Anthropic's Financial Analysis Solution. It covers four areas: DCF (discounted cash flow) modeling, comparable analysis, earnings interpretation and risk assessment. Anthropic describes the prompts as battle-tested and as encoding best practices from leading financial institutions.

**If the agent is headed for production,** Amazon Bedrock AgentCore is the component for that stage. It provides purpose-built services and tools for dynamic agent workloads, with capabilities such as secure identity management, memory, code interpretation, web automation, gateway and observability. Working together, these are meant to eliminate the need to manage complex agent infrastructure.